# Event trace: two workflow runs in one Managed Agents session

Imagine an agent in Claude Managed Agents (beta) that has dynamic workflows and is asked to process several hundred documents. A workflow run is the unit in which the agent handles such many-piece work, and each run has a `workflow_run_id`. The client keeps a set of the IDs of open runs. The trace below calls the two runs A and B.

| Step | Event | Open set afterward | Client action |
|---|---|---|---|
| 1 | `workflow_run.created` (A) | {A} | Add the ID |
| 2 | `workflow_run.status_ended` (A) | {} | Remove the ID, read `result.type` |
| 3 | `workflow_run.created` (B) | {B} | Add the ID |
| 4 | `workflow_run.status_ended` (B) | {} | Remove the ID, read `result.type` |
| 5 | `session.status_idle`, `end_turn` | {} | Stop |

At step 2 the set is empty, yet the client continues. The agent takes a turn on the run's ending notice and can start another run in that turn, as it does at step 3. Completion needs two conditions together on a `session.status_idle` event: no open run, and `event.stop_reason.type == "end_turn"`. Had run B been paused and an `end_turn` idle arrived with B still in the set, the loop would have kept reading.

Steps 2 and 4 also tell the client how each run finished, because `workflow_run.status_ended` carries a `result` object. In Python:

```python
case "workflow_run.status_ended":
    open_runs.discard(event.workflow_run_id)
    print(f"Run {event.workflow_run_id} ended: {event.result.type}")
```

A `workflow_run.error` event would not change the set, since it is not the end of a run.

One event overrides the bookkeeping. If `session.status_terminated` arrives at any step, the loop exits regardless of what the set contains.